The qPCR standard column set is one of four technique-specific layouts in the flattening guide of the instrument-data-to-allotrope skill, part of the bio-research plugin in the anthropics/knowledge-work-plugins repository. It lists twelve snake_case columns for turning hierarchical ASM JSON from a qPCR run into a flat CSV table, where each measurement becomes one row:

```
sample_id, target_name, well_position, ct_value, ct_mean, ct_sd,
quantity, quantity_unit, amplification_efficiency,
analyst, measurement_datetime, instrument_serial_number
```

The last three columns hold metadata that is repeated on every row.